What is the smallest valid request for a federated Anthropic token? With Workload Identity Federation on Claude Platform, it states a fixed grant type, the identity provider's OIDC JWT, the federation rule to evaluate and the organization's UUID. Those four values are sent as JSON to `POST /v1/oauth/token`:

```json
{
  "federation_rule_id": "fdrl_...",
  "organization_id": "<UUID>",
  "assertion": "<OIDC JWT>",
  "grant_type": "urn:ietf:params:oauth:grant-type:jwt-bearer"
}
```

This form is enough for a rule with one enabled workspace. If the rule covers all workspaces or more than one, the body must also include `"workspace_id": "wrkspc_..."`.